**Skill directory structure**

A skill for Claude is a folder named after the skill. The directory name must match the `name` field in `SKILL.md`, so a skill with `name: brand-guidelines` lives in `brand-guidelines/`. `SKILL.md` is the only required file. The `references/`, `assets/` and `scripts/` folders are optional and hold material that `SKILL.md` points Claude to.

```text
brand-guidelines/
├── SKILL.md              # required
├── references/           # optional
│   └── voice-and-tone.md
├── assets/               # optional
│   └── slide-template.md
└── scripts/              # optional
    └── check_contrast.py
```